A platform lead once steered his whole team onto a single model for coding and now wants people to choose for themselves. He deleted the entry from one configuration, but teammates report that fresh sessions still open on the old choice.

In Claude Desktop's Code tab, the managed settings key `model` sets what new local sessions start on, and undoing it takes two steps:

1. Remove the `model` key from each managed source that sets it, and have users restart Claude Desktop.
2. Have each user pick a model before sending a session's first message, in each folder they use.

Until a user has done step 2, new sessions can still start on the removed model. If the organization default model overrides user selection, he must also turn off **Always start with the default model and effort level** in **Organization settings > Models** and in each custom role with its own default.